`run_custom_tool` is supplied by the developer, not by the Anthropic Rust SDK. It appears in the loop that streams Claude Managed Agents (beta) session events over SSE (server-sent events). The function takes two arguments, the tool's name and the tool's input, the second as a `serde_json::Value`. The loop calls it and keeps the returned `String` as the tool's output.

```rust
let output: String = run_custom_tool(name, input);
```